**Does the k12-check-for-understanding skill always use the Learning Commons Knowledge Graph call sequences, or only sometimes?**

Only sometimes. The call sequences live in `learning-commons-kg.md`, a reference file inside the k12-check-for-understanding skill in the GitHub repository anthropics/k12-teacher-skills. That skill builds a 1–3 item formative check for a math standard. The reference file is used by Step 2 of the skill, and it applies only when the Learning Commons Knowledge Graph connector is available. When the connector is not available, the skill skips those sequences and follows the not-connected branch written in its SKILL.md instead.